The Agent SDK monthly credit, a per-user allowance for Claude Agent SDK usage on Claude Pro, Max, Team, and Enterprise plans starting June 15, 2026, is sized for individual experimentation and automation. It isn't sized for shared production automation at scale. Teams running that kind of workload should use Claude Platform with an API key, which gives them predictable pay-as-you-go billing.